**Q: Do the Claude usage and cost endpoints need anything special on the request? And can I trust the latest numbers as live?**

The Usage and Cost Analytics API uses a beta header, so your requests to its usage and cost endpoints need that header. Take its exact value from `https://platform.claude.com/docs/en/manage-claude/usage-cost-analytics-api.md`. Don't assume the figures are live: the same page states how fresh the data is, and you should read that before treating recent numbers as final. When you build the query, you shape it with dimensions and filters. It also has to stay inside the limits on date range and on time buckets, the intervals into which results are grouped.